A support operations manager at a furniture retailer has a list: send call-center activity to other systems, stop the agents' side app from mixing up customers when they juggle several conversations, put the chatbot on both the website and the phone apps, and keep its answers current.

Each item matches a guide in the use-case index of the `zoom-general` skill (partner-built Zoom plugin for Claude, anthropics/knowledge-work-plugins). "Contact Center Integration" connects Zoom Contact Center signals into external systems. "Contact Center App Lifecycle and Context Switching" implements event-driven engagement state and safe context switching in Contact Center apps. "Virtual Agent Campaign Web and Mobile Wrapper" deploys campaign-based Virtual Agent chat across a website and Android/iOS WebView wrappers. "Virtual Agent Knowledge Base Sync Pipeline" automates knowledge-base ingestion with either a web sync strategy or a custom API connector.